**Claude Desktop configuration precedence on macOS**

Claude Desktop on macOS reads its configuration from three sources, ranked from highest precedence to lowest:

1. Machine profile: `/Library/Managed Preferences/com.anthropic.claudefordesktop.plist`
2. User profile: `/Library/Managed Preferences/<user>/com.anthropic.claudefordesktop.plist`
3. Local user configuration: `~/Library/Application Support/Claude-3p/configLibrary/`

The first two are the Managed Preferences locations that an MDM-delivered profile lands in. The third holds values authored locally by the user.